**Q: A colleague told me that in the Zoom Video SDK for Web, the same call turns caption translation both on and off. Can that be true?**

Your colleague is correct. The method is `setTranslationLanguage`, on the transcription client returned by `client.getLiveTranscriptionClient()`. Given a language such as `LiveTranscriptionLanguage.Spanish`, it translates transcriptions into that language. Called with no argument at all, it disables translation. The transcription guide in the Zoom plugin, a partner-built Claude plugin in anthropics/knowledge-work-plugins, shows both forms:

```javascript
import { LiveTranscriptionLanguage } from '@zoom/videosdk';

// Translate transcriptions to another language
await transcriptionClient.setTranslationLanguage(
  LiveTranscriptionLanguage.Spanish
);

// Disable translation
await transcriptionClient.setTranslationLanguage(); // No argument
```